**Resend, answer, or discard?**

An async tools loop has three possible moves after a Claude Messages API response leaves a server tool call or MCP connector call without a result. It can send the response back alone, adding no `user` message. It can reply to the response's `tool_use` blocks together in one `user` message. Or it can leave the response out of `messages` entirely. The response's `stop_reason` selects the move: `pause_turn` for the first, `tool_use` for the second, and any other value, `max_tokens` for example, for the third.